**Do I need to archive or clean up advisor threads in Claude Managed Agents? And who writes the prompt they receive?**

The thread ends on its own. In Managed Agents (beta), the platform spawns a thread named `anthropic.advisor` for each consultation with the advisor model, and it terminates itself when the consultation completes. The typical sequence is:

1. `session.thread_created`
2. `session.thread_status_running`
3. `agent.thread_message_received` (the advice)
4. `session.thread_status_idle` with `stop_reason: end_turn`
5. `session.thread_status_terminated`

The advice can land after events 4 and 5. As for the input, the platform composes it and the agent doesn't send it. A consultation emits no `agent.tool_use` event, and no `agent.thread_message_sent` event shows on the session's event stream. Advisors aren't available on Amazon Bedrock.